While wiring up change handling in a Model Context Protocol (MCP) client, Haruto looks for a push message dedicated to resource templates and cannot work out which one to listen for.

MCP proposal SEP-2549 (created 2026-04-09) lays out how clients learn of changes through notifications pushed by the server:

| Server method | Notification |
| - | - |
| `tools/list` | `notifications/tools/list_changed` |
| `prompts/list` | `notifications/prompts/list_changed` |
| `resources/list` | `notifications/resources/list_changed` |
| `resources/templates/list` | `notifications/resources/list_changed` |
| `resources/read` | `notifications/resources/updated` |

Templates share `notifications/resources/list_changed` with the resource list, so Haruto's handler for that message should cover both `resources/list` and `resources/templates/list`. For content fetched with `resources/read`, the matching message is `notifications/resources/updated`. The mapping reflects the protocol as the proposal described it; the current MCP specification is authoritative.